`has_more` is the response field that tells a cURL user when a Usage and Cost Analytics API cost report is complete. Until it is `false`, send the same request again and set `page` to the `next_page` value from the latest response. This manual loop applies to the beta reports by claude.ai project and project tag for Claude Enterprise organizations. It isn't needed with the SDK or the `ant` CLI, which request every page automatically.